`comps` is the trading comparables skill in the Daloopa plugin for Claude. According to the plugin's Claude marketplace listing, it performs "Trading comparables analysis with peer multiples and implied valuation." The description names two parts of that analysis, the peer multiples and the implied valuation. `comps` is one of six financial analysis skills that the listing shows as included.